**Q: New Mac, fresh Claude Code install. It says git isn't installed, but I can see a file at `/usr/bin/git`. Is Claude Code looking in the wrong place?**

No, it found that file. The file at `/usr/bin/git` is Apple's stand-in, and the developer tools that provide git aren't installed on your machine. When a step in Claude Code needs git and the stand-in is what it finds, Claude Code doesn't start the stand-in. It shows this text in its place:

```text
git is not installed on this Mac. To install it, run xcode-select --install, then try again.
```

You may see those sentences embedded inside a longer message, and they mean the same thing there.